**The system prompt as the control surface for workflow runs**

Most API features are driven by parameters. Dynamic workflows in Claude Managed Agents (beta) are largely driven by prose. Once an agent has a `multiagent` block of type `multiagent_20261001` with `workflows` enabled, it can write a workflow and execute it as a run, in which many agents share a job. Both acts belong to the agent, and the API offers no call for launching a run. What remains to the developer is language: the system prompt, and the `user.message` that describes the work or requests a run.

The prompt has two jobs. The first is mandatory: saying when a run is warranted. An agent with workflows enabled has the ability, but it should also be prompted to use it. The instruction stays selective, because each agent in a run consumes tokens, and "always use a workflow run" is the wording to avoid.

The second job depends on the task: describing how a run should proceed. Since the agent derives the workflow from its prompt, sentences in the prompt shape the run. Four kinds are useful, each phrased in the vocabulary of the agent's domain and included only when the job needs it:

- a second-look review of the items,
- a rule for what happens when an agent fails,
- passing the date and time to the run's agents,
- a time limit.

The first kind addresses a common misreading of parallelism. Reading items side by side and merging the results makes a run fast and gives it coverage. Quality rises through a different step, a review of every item, which costs about one additional agent per item.